**Q: A coworker said she checks off tasks on our project board from inside Claude. Is that real, or is Claude just describing the board in text?**

It's real, and the feature is called an interactive connector. It lets you work in a connected service, such as a task tracker or an analytics tool, while staying in your Claude conversation. Ask for something the connector can show, and Claude displays an app from that service right in the conversation. You can click, filter, or edit in that app. Ask about a project, for example, and a task tracker's connector can display the project board so you can check off tasks.

One caution: some of what you select in the app takes effect in the service immediately, so learn which actions ask for your approval before you start clicking.